After subscribing a GitHub pull request with `@claude review always` in a repository where Claude's Code Review is set to **Manual** or **Once after PR creation**, you may no longer want pushes to start reviews. A top-level comment ends the subscription. A review in progress keeps running, no new one begins, and the reply from Claude arrives as a comment rather than a check run. Three wordings do this: `@claude review pause`, `@claude review off`, and `@claude review stop`.